**Do Claude Managed Agents transcripts disappear when I close the stream? And does Zero Data Retention cover event deltas?**

Closing a connection doesn't remove anything. Sessions in Claude Managed Agents are stateful resources, and their transcripts persist until you delete them. If you want a transcript gone, deleting it is your step to take.

On the second question, event deltas (the beta feature that previews an agent's response text during generation) are not eligible for Zero Data Retention, abbreviated ZDR. There is one exception, which is self-hosted Managed Agents under Legacy ZDR. Outside that case, plan on the feature being ineligible, even though the preview text is only a temporary display aid that your client discards once the buffered `agent.message` arrives.